**Finding the exact scopes before calling a Zoom Team Chat endpoint**

Before implementing a call to the Zoom Team Chat API, a developer should look up the exact scopes on that operation's page in the Zoom API Hub. The reason is that each operation defines its own scopes, and the names are often granular. This advice comes from the notes of the Zoom plugin's Team Chat reference, the file `references/team-chat.md` in the rest-api skill of the partner-built Claude plugin in anthropics/knowledge-work-plugins.